**Q: Is there a way to hook RSVPify up to Claude?**

Yes. RSVPify has a listing in the Claude marketplace at claude.com/marketplace/plugins/rsvpify. It is offered as a connector, an integration that lets Claude take actions in RSVPify from inside a conversation. The listing's tagline is "Run your event operations in RSVPify, end-to-end", and the page carries an "Add to Claude" option that opens in a new tab. RSVPify itself is an event operations platform, and the connector's stated purpose is running event operations with RSVPify and Claude together, from building an event website through to generating reports.